**Requests that don't come from the user's laptop**

Liang, an identity engineer at an airline caterer, expects a planner's Claude requests for SharePoint files to be judged by the laptop and office network she is using today. His access rules seem to see something else.

Microsoft Conditional Access policies do apply to Claude's Microsoft 365 connector, though not always as they apply to someone working directly in Microsoft 365. When a user connects, Entra evaluates the policies against that sign-in. Every later request is made by Claude's servers. In Anthropic's testing, Entra evaluates those later requests as coming from Anthropic's outbound IP addresses, identifying the member and carrying the device recorded when they connected. The member's current device and network are not what Entra evaluates, so Liang should review each policy with that in mind.